When Claude needs files in a folder such as `../docs/`, which lies outside the directory where Claude Code was started, that folder can be made an extra working directory. List its path in the array `permissions.additionalDirectories`, which has no value by default:

```json
{"permissions": {"additionalDirectories": ["../docs/"]}}
```

Don't expect Claude Code to pick up the added folder's `.claude/` contents, because most of that configuration isn't discovered from additional directories.